Each refusal category value on Claude Platform labels a kind of refusal, that is, a kind of request that a Claude model declined. Anthropic's "Refusal categories" reference explains the values individually. For every one, it describes what the value covers and how to handle a refusal that falls under it, so a developer who meets an unfamiliar value can look up both its scope and the recommended response.